A Python workload that federates to the Claude API from Idira Secure Workload Access (SWA) without a token file needs a token provider: a function returning a JWT-SVID (identity token) string for the audience `https://api.anthropic.com`. The audience is passed as a set of strings, hence the braces below. After `pip install spiffe` and with `SPIFFE_ENDPOINT_SOCKET` holding the SWA Agent socket address, the class that makes the connection is `JwtSource`.

```python
from spiffe import JwtSource

jwt_source = JwtSource()

def fetch_jwt_svid() -> str:
    return jwt_source.fetch_svid(audience={"https://api.anthropic.com"}).token
```